**Don't wait for `running` after every budget change**

Code that lifts the budget of a Claude Managed Agents (beta) session reporting `budget_reached` and then blocks until the session is `running` can wait for a status that the update doesn't bring. If no dynamic workflow run, no thread and no unread ending notice paused at the budget remains, the update has nothing to start. A notice that the client's interrupt is holding is left out of that check. What arrives in this case is a new `session.status_idle` without `budget_reached`.